**Q: If our Slack channel was set up for Claude Tag before Terraform took it over, I assume `created_at` shows the original setup time and not the day of the takeover. Right? And can I tell where each setting's value comes from?**

That assumption holds. On `anthropic_beta_claude_tag_slack_channel`, a resource of the Anthropic Terraform provider, the read-only `created_at` is the time the channel was set up, by whichever route. It does not change for as long as the channel's identifier, `id`, does not change.

For your second question, read the `sources` attribute, which is also read-only. For each setting, it gives the settings level that the value in `settings` comes from. This is useful because a setting that has been cleared on the channel is inherited.